A Skill bundle is the directory that defines a custom Agent Skill for the Claude API. It holds a `SKILL.md` file whose YAML frontmatter supplies `name` and `description`, together with whatever supporting scripts or resources the Skill needs. On upload, `SKILL.md` has to be located either at the root of the upload or at the top of a single enclosing folder.